**Q: The Claude Code bug I want to report has shown up across several sessions this week. Can one feedback report cover them, or does it only grab what I'm doing now?**

One report can cover them. Before you submit from the Claude Code feedback dialog, you choose how much history to include:

* The current session only, which is the default.
* The current session plus other sessions from the same project over the last 24 hours or 7 days.

For a problem that has recurred all week, pick the 7-day option. The extra sessions come only from the same project. Conversation history in a feedback report includes code, so a wider window shares more of it.